Connecting Claude to a web service or a cloud application calls for a server hosted on the internet, not on the user's device. The Model Context Protocol (MCP), Anthropic's open standard for connecting AI applications with tools and data sources, calls this a remote MCP server. Servers meant for desktop integrations and local tools belong to the other type, local MCP.